"Convert the flour amount to grams," says the prompt in a recipe-import tool. Claude Sonnet 5 converts the flour and leaves the sugar and butter in cups. The developer had expected it to take the hint.

Literal reading explains the result. Claude Sonnet 5 interprets a prompt explicitly, and more so at lower effort levels. An instruction about one item is not quietly extended to other items, and requests that nobody made are not inferred. Broad application requires the prompt to name the scope. The general pattern is a sentence like "Apply this formatting to every section, not just the first one." For the recipe tool it becomes:

```text
Convert the quantity of every ingredient to grams, not only the flour.
```

Other prompts in the tool deserve the same review wherever a single example was standing in for a general rule.